# Worked example: an addition tool with the Claude Go SDK tool runner

Goal: let Claude Opus 5.6 answer "What's 15 + 27?" by calling a Go function. The tool runner, a beta SDK helper that executes tools and manages the conversation, does the looping.

The work starts with an input struct. Its `json:` tags name the parameters and its `jsonschema:` tags describe them. The SDK reflects on this struct to produce the JSON schema, so none is written by hand.

Next comes `toolrunner.NewBetaToolFromJSONSchema`, from `github.com/anthropics/anthropic-sdk-go/v2/toolrunner`. Its three arguments are a name, a description and a handler, and it gives back the tool plus an error. The handler accepts a context and the struct, and returns an `anthropic.BetaToolResultBlockParamContentUnion` with an error. Text goes in the union's `OfText` field.

Finally, `NewToolRunner` takes the slice of tools first and the parameters second.

```go
package main

import (
	"context"
	"fmt"
	"log"

	"github.com/anthropics/anthropic-sdk-go/v2"
	"github.com/anthropics/anthropic-sdk-go/v2/toolrunner"
)

type CalculateSumInput struct {
	A int `json:"a" jsonschema:"required,description=First number"`
	B int `json:"b" jsonschema:"required,description=Second number"`
}

func main() {
	client := anthropic.NewClient()
	ctx := context.Background()

	calculateSum, err := toolrunner.NewBetaToolFromJSONSchema(
		"calculate_sum",
		"Add two numbers together.",
		func(ctx context.Context, input CalculateSumInput) (anthropic.BetaToolResultBlockParamContentUnion, error) {
			return anthropic.BetaToolResultBlockParamContentUnion{
				OfText: &anthropic.BetaTextBlockParam{Text: fmt.Sprintf("%d", input.A+input.B)},
			}, nil
		},
	)
	if err != nil {
		log.Fatal(err)
	}

	runner := client.Beta.Messages.NewToolRunner(
		[]anthropic.BetaTool{calculateSum},
		anthropic.BetaToolRunnerParams{
			BetaMessageNewParams: anthropic.BetaMessageNewParams{
				Model:     anthropic.ModelClaudeOpus5_6,
				MaxTokens: 1024,
				Messages: []anthropic.BetaMessageParam{
					anthropic.NewBetaUserMessage(anthropic.NewBetaTextBlock("What's 15 + 27?")),
				},
			},
		},
	)

	for message, err := range runner.All(ctx) {
		if err != nil {
			log.Fatal(err)
		}
		fmt.Println(message)
	}
}
```

Ranging over `runner.All(ctx)` yields a message and an error together, and the loop tests `err` before it prints anything.